Something is off in a real-estate listing writer: the command runs, but the reply reads as if the prompt never arrived intact. The developer has been adding `echo` lines around the call, which show what the shell holds but not what went over the network.

The `ant` CLI, the command-line tool for the Claude API, can print the exchange itself. With `--debug` added, it writes the exact HTTP request and the exact HTTP response to stderr, each with headers and body. API keys are redacted in that output.

```bash
ant --debug messages create \
  --model claude-opus-5-6 \
  --max-tokens 1024 \
  --message '{role: user, content: [{type: text, text: "Describe a two-bedroom loft."}]}'
```

The request body shows how the CLI turned the relaxed YAML-like `--message` value into what it sent, and the response half shows what the API returned.